Ravi has edited a configuration file and renamed a template in the claude-for-financial-advisors repository. He wants to know what to verify before he pushes.

Anthropic's contributing guide asks for two checks. The first is that these three files are valid JSON:

```
.claude-plugin/plugin.json
.claude-plugin/marketplace.json
.mcp.json
```

The second is that any relative path referenced from a `SKILL.md`, the file that defines a skill, exists. Ravi's renamed template makes this one relevant, since a skill may still point at the old name.

One automated check follows under a specific condition. On pull requests that touch `.mcp.json`, where the plugin's connectors are declared, the `check-mcp-urls` workflow probes every connector URL. If the file Ravi edited was `.mcp.json`, all of its connector URLs get probed.